On her first attempt to bring up the HTTPS proxy for her team's Claude Code runners and sessions, Amara runs `claude self-hosted-agent-proxy run`. It exits immediately with status 2 and prints:

```
invalid setting: SELF_HOSTED_AGENT_PROXY_CA_FILE: required
```

For the self-hosted Agent Proxy, status 2 means that startup failed on a missing or invalid setting, or on a log file or hooks folder that the proxy can't use. The message identifies the variable at fault but leaves out its value, so Amara has to check the value in her own configuration.

Here the fix is to set `SELF_HOSTED_AGENT_PROXY_CA_FILE`, a required variable, to the path of the interception certificate authority's PEM file, and start again. A CA file that is set but can't be loaded gives a different status, 1.